In an autonomous or wakeup-driven session, a Seedance video run should not start on the same turn as the reference image edit; it waits for the next turn and an explicit signal from the user. An attentive user in an active session needs less: if the Nano Banana edit (the "banana edit") looks good, a single brief approval turn will do. Both conditions come from the confirmation rules that the QuickDesign skill, in the anthropics/claude-plugins-community repository, gives Claude.